**When the third-party telemetry opt-out does not apply in Claude Code**

Using Claude Code with a third-party provider, for instance Microsoft Foundry, Amazon Bedrock, Google Cloud's Agent Platform, or Claude Platform on AWS, normally triggers an automatic telemetry opt-out. There is a case where it does not, and opting out then depends on the standard `DISABLE_TELEMETRY` variable. That case arises when a platform embedding Claude Code manages model provider routing on its behalf and has set `CLAUDE_CODE_PROVIDER_MANAGED_BY_HOST`.